**New to this. I gave Claude a batch tool schema and wrote the function that loops over the calls. Is anything else needed?**

Yes, your main tool routing function needs a branch for it. In the Python example from the Claude Academy course "Claude with Google Cloud's Vertex AI", `run_tool` maps a tool name to the function that runs it. The `batch_tool` branch sits beside the existing tools and hands the input to `run_batch`, the function that executes each invocation in Claude's list.

```python
def run_tool(tool_name, tool_input):
    if tool_name == "get_current_datetime":
        return get_current_datetime(**tool_input)
    elif tool_name == "add_duration_to_datetime":
        return add_duration_to_datetime(**tool_input)
    elif tool_name == "set_reminder":
        return set_reminder(**tool_input)
    elif tool_name == "batch_tool":
        return run_batch(**tool_input)

def run_batch(invocations=[]):
    batch_output = []
    for invocation in invocations:
        name = invocation["name"]
        args = invocation["arguments"]
        tool_output = run_tool(name, args)
        batch_output.append({"tool_name": name, "output": tool_output})
    return batch_output
```